**Q: We run workshops and the odd webinar on an app built with the Zoom Windows Meeting SDK. People keep asking to pick their own breakout room. Which settings control that sort of thing?**

Those settings are fields of the `BOOption` struct, which the Creator role applies with `IBOCreator::SetBOOption`. Setting `IsParticipantCanChooseBO` lets participants self-select a room. The other two participant-permission fields are `IsParticipantCanReturnToMainSessionAtAnyTime` and `IsAutoMoveAllAssignedParticipantsEnabled`. Webinars have their own three fields: `IsPanelistCanChooseBO`, `IsAttendeeCanChooseBO` and `IsAttendeeContained`. The breakout rooms example in the Zoom plugin, found in Anthropic's knowledge-work-plugins repository, sets all six to true on a `BOOption` named `option`:

```cpp
// Participant permissions
option.IsParticipantCanChooseBO = true;      // Participants can self-select room
option.IsParticipantCanReturnToMainSessionAtAnyTime = true;
option.IsAutoMoveAllAssignedParticipantsEnabled = true;

// For webinars
option.IsPanelistCanChooseBO = true;
option.IsAttendeeCanChooseBO = true;
option.IsAttendeeContained = true;
```